**Why deal multiples tend to run above market multiples**

A control premium is the amount by which an acquirer's offer price exceeds the target's unaffected share price, expressed as a fraction of that unaffected price. Because acquisition prices contain this premium, multiples drawn from precedent M&A transactions are typically higher than multiples drawn from publicly traded comparable companies (trading comps). An illustrative pairing is 13.0x EV/EBITDA for precedents against 11.0x for trading comps. That explanation and example belong to the valuation-methodologies reference of the initiating-coverage skill, found in the equity-research plugin of Anthropic's anthropics/financial-services repository.